A Java program can read what has happened in a Claude Managed Agents session without holding a stream open. Polling does this: the program requests the session's event list, iterates over it, and looks at each event's type with `event.type()`. The Anthropic Java SDK call for it is `list(session.id())` on the beta session events service, followed by `autoPager()`:

```java
for (var event : client.beta().sessions().events().list(session.id()).autoPager()) {
    System.out.println(event.type() + ": " + event);
}
```

Streaming is the alternative, and it uses `client.beta().sessions().events().streamStreaming(session.id())` to deliver live events.